# Troubleshooting: missing or misplaced Anthropic SDK spans

These entries cover OpenTelemetry tracing in the Anthropic SDK. A tracer provider is the object that creates spans and hands them to your exporter.

**Symptom: the SDK emits nothing (any language).** Check three things: the tracer provider is registered before the first call, the latest SDK version is installed, and the environment variable `ANTHROPIC_OPEN_TELEMETRY` is not `false`.

**Symptom: the Java SDK ignores the registered provider, or sends no trace context to the Claude API.** Some other dependency has set `opentelemetry-api` to a version lower than 1.57.0. Raise it to 1.57.0 or later.

**Symptom: a TypeScript import fails with "Named export 'SeverityNumber' not found".** This happens when importing `@opentelemetry/exporter-trace-otlp-http`. Starting at 0.300.0, the exporter requires a newer `@opentelemetry/api` than `@opentelemetry/sdk-trace-node` permits. To keep `@opentelemetry/sdk-trace-node`, install an older exporter:

```bash
npm install @opentelemetry/exporter-trace-otlp-http@"<0.300"
```

To run the latest exporter, replace `@opentelemetry/sdk-trace-node` with these packages and set up your tracer provider with them:

```bash
npm install @opentelemetry/api @opentelemetry/sdk-trace @opentelemetry/context-async-hooks @opentelemetry/core
```

**Symptom: spans arrive, but the hierarchy is wrong.** Either SDK spans sit outside your spans, or spans made by your tool sit outside the tool span. Make the SDK call while one of your own spans is open, and review how the tracer provider is set up. Go has an extra rule: the tool runner hands each tool a `ctx`, and the tool's spans must start from that `ctx`.